**How to lay out a Zoom Video SDK delegate header on Linux**

These steps follow `BotDelegate.h` from the "Session Join Pattern" example in the Zoom plugin, a Claude plugin for Zoom integrations in anthropics/knowledge-work-plugins. A delegate is the class whose overridden virtual methods receive the SDK's session callbacks.

1. Bring in the headers. The example needs `zoom_video_sdk_api.h`, `zoom_video_sdk_interface.h` and `zoom_video_sdk_delegate_interface.h` from the SDK, along with `<stdio.h>` and `<atomic>`.

2. Write `USING_ZOOM_VIDEO_SDK_NAMESPACE` on its own line, after the includes and before the class.

3. Open the class with `class BotDelegate : public IZoomVideoSDKDelegate {`.

4. Declare the password callbacks. Both take the same handler type:

```cpp
virtual void onSessionNeedPassword(IZoomVideoSDKPasswordHandler* handler) override;
virtual void onSessionPasswordWrong(IZoomVideoSDKPasswordHandler* handler) override;
```

Anyone copying the example header should know that it lists these two names a second time, as empty overrides further down.

5. Add the host and manager callbacks. Only the first of the three has a helper parameter:

```cpp
virtual void onUserHostChanged(IZoomVideoSDKUserHelper* pUserHelper, 
                              IZoomVideoSDKUser* pUser) override;
virtual void onUserManagerChanged(IZoomVideoSDKUser* pUser) override;
virtual void onUserNameChanged(IZoomVideoSDKUser* pUser) override;
```

6. Give the remaining required callbacks an empty body. The example handles chat this way, in `onChatNewMessageNotify`, `onChatMsgDeleteNotification` and `onChatPrivilegeChanged`. It does the same for the command channel, in `onCommandReceived(IZoomVideoSDKUser*, const zchar_t*)` and `onCommandChannelConnectResult(bool)`.